**Bundled fixes (preserved-thinking migration pitfall)**

A bundled fix is one diff that repairs two or more causes of prefix mismatch, meaning history changes that invalidate replayed `thinking` blocks on the Claude API. The problem is twofold: the improvement cannot be attributed to either cause, and neither repair can be reverted without the other. Limit each diff to a single cause and take a fresh measurement after it.